**The MCP Registry**

The MCP Registry, at registry.modelcontextprotocol.io, lists Model Context Protocol (MCP) servers published by companies and by community members. An MCP server lets a Large Language Model (LLM) securely access tools and data sources. The registry is the place to visit for more servers beyond the official reference ones, such as Fetch, Git and Memory.